A pet adoption site matches families with animals through a chat built on Claude Opus 5. The shelter's budget is small, and the volunteer developer plans to switch off the model's reasoning step to spend fewer tokens.

Lowering effort is the better control. Effort sets how much Claude Opus 5 thinks, and thinking is on by default. For most tasks, thinking enabled at `low` effort performs better than thinking disabled at similar cost.

Staying with thinking on also serves as the primary mitigation for two artifacts that occasionally appear in Claude Opus 5's visible output when thinking is disabled: tool calls written as plain text, which never run, and internal XML tags showing in the reply. The developer should leave thinking enabled, step effort down from the default `high` to `low`, and confirm on the site's own evals that quality holds.